**Q: My impression is that Claude's Litigation Legal plugin is basically a tracker for cases and dates. It doesn't produce actual work product, right?**

That impression covers only part of it. The Litigation Legal plugin does manage a litigation portfolio, but its Claude marketplace listing says it also "does the work." Five kinds of work are named: claim charts, chronologies, deposition prep (the listing shortens this to "depo prep"), privilege logs and brief drafting. The claim charts come in both patent and civil forms, so that capability is not limited to patent cases. A user can therefore turn to the same plugin to keep track of matters and deadlines and to get a chronology built or a brief section drafted.